A deployment script at a bike-share company stops at a placeholder that says "paste the key here." The script came from a sister team on the Claude API. This team reaches Claude through Claude Models on Google Cloud (Anthropic managed) and wants its fleet-rebalancing agent to run commands on company servers.

The placeholder is for an environment key, which a worker authenticates with in a Claude Managed Agents (beta) self-hosted sandbox. The worker is the program that executes the agent's bash and file tool calls on your machines. The sister team generated its key in the Claude Console. On Claude Models on Google Cloud (Anthropic managed), and likewise on Claude Platform on AWS, the worker authenticates with the platform's credentials instead, so the key step can be removed. On the Google Cloud route, the team also writes its own worker rather than running a prebuilt one.